# How to Prepare a Production-Based Chronology with `--documents` Mode

The `/chronology` skill in the litigation-legal plugin of Anthropic's claude-for-legal repository has a `--documents` mode for building a timeline from produced documents. These steps follow what the skill tells Claude to load and ask.

1. **Check the plugin configuration.** The skill loads CLAUDE.md in both of its modes. For a firm associate, `## Case theory` and `## Document review` identify the platform and custodians, whereas in-house users rely on `## Landscape` for document sources. The work-product header comes from `## Outputs` and the privilege-flagging rule from `## Decision posture`. A prior `chronology.md` for the matter and any files or paths you give in the session are loaded too.

2. **Point at an index if you have one.** Claude reads a Bates-range manifest or production index when you identify it. With a connector for Everlaw, Relativity, DISCO or Aurora available, it also reads platform metadata by custodian and date range.

3. **Consider privilege before extraction.** The skill notes that eDiscovery productions, particularly rolling or common-interest ones, often contain privileged or unreviewed material, and that in-house matter files are often privileged by default. Attorney-client, work product, common interest and joint defense privilege are the kinds it lists.

4. **Pick posture B if screening is incomplete.** Under "Mixed or not yet screened," every entry gets a `priv` value: `ok` for clearly non-privileged material, `flag` for potentially privileged material (attorney-client, work product, common interest), or `review` when the source is unclear. Flagged entries are visually marked, and the Statement-of-Facts variant omits them by default.

5. **Supply the documents.** The production export or Bates set is read by Bates range and date. An available eDiscovery MCP connector is pulled by custodian and date range. Raw custodial mailboxes or drive exports are read if you provide them.

6. **Expect a coverage prompt.** Claude is told to ask when coverage looks thin for a key custodian or date range.